A successful Claude API response that lacks a thinking block, even though the request set `budget_tokens`, means the request was served with thinking turned off. Look for a tool loop that discards the thinking block, or for a prefill at the end of the request. Either one leaves the assistant turn in progress without a leading thinking block, which is the condition under which extended thinking is silently switched off.